The customer's own account and API key are required for any Claude for Legal connector labeled "customer subscription", and setup happens either through `claude mcp` in Claude Code or in the plugin's `.mcp.json` file. Every plugin also uses Google Drive, for reading docs, sheets and slides and fetching by link, and Slack, for reading channels, searching, and sending messages and canvases. These links, which give Claude read access and scoped write access to the user's data, are the repository's MCP connectors.